**RBAC for `-claim-mode direct` in cma-dispatcher**

`-claim-mode direct` makes Anthropic's `cma-dispatcher` create each CMA session's Sandbox itself, with a per-sandbox nonce stored in a Secret, instead of creating a SandboxClaim. This direct path, which the GKE add-on needs, calls for a different set of Kubernetes permissions in place of the claim path's grants:

| resource | verbs |
|---|---|
| `sandboxes` | create, get, list, watch, patch, delete |
| `sandboxtemplates` | get |
| `secrets` | create |